A game studio wants an agent to run asset-build scripts on its own machines. One team calls the Claude API directly, a second works through AWS, and a third through Google Cloud. The lead engineer needs to know whether all three can use the same approach.

They can. Self-hosted sandboxes in Claude Managed Agents run an agent's tool calls on infrastructure you control. The feature is in beta, under the beta header `managed-agents-2026-04-01`, on three platforms:

- Claude API
- Claude Platform on AWS
- Claude Models on Google Cloud (Anthropic managed)

Google Cloud carries one extra task. A worker is the process on your infrastructure that picks up sessions and executes their tool calls, and on Claude Models on Google Cloud (Anthropic managed) you write that worker yourself. It calls the Environments Work endpoints. The studio's third team should plan time for building it.